**Do I have to wait for MCP filesystem write support before I can use the Skills extension?**

No. The MCP Skills extension, published by the Skills Over MCP Working Group, has no dependency on filesystem write operations. For file reads it relies on Resources, and it defines directory reading as an optional feature. The MCP Filesystems Working Group, which plans write operations such as create, update and delete for Resources, lists Skills Over MCP as a related group and plans to coordinate with it on future resource operations that affect skills.